**`CLAUDE_CODE_DISABLE_SHIP` in Claude Code**

`CLAUDE_CODE_DISABLE_SHIP` is a Claude Code environment variable that covers two commands. Although its name mentions only one, setting it to `1` turns off both `/ship` and `/steward`. The variable requires Claude Code v2.1.331 or later. Exported in a shell, it lasts for that terminal session, as in this macOS, Linux or WSL example:

```bash
export CLAUDE_CODE_DISABLE_SHIP=1
claude
```